"[Retiring] Intuit QuickBooks", the Claude connector that will stop working in January 2027, has a migration order set out in its listing. The first step is to connect the replacement, which is Intuit QuickBooks, or Intuit Accountant Suite [Beta] for accountants. The second step is to migrate automations and skills. Disconnecting from [Retiring] Intuit QuickBooks comes last.